**In a twelve-part employee handbook, I showed the bullet style I wanted on Part 1 only. Why are Parts 2 through 12 untouched?**

Claude Sonnet 5 takes a prompt at its word. An instruction attached to one item stays attached to that item, and the model won't quietly stretch it over the others. The effect is strongest at lower settings of the effort parameter, which trades intelligence against token spend. Since your request named Part 1, Part 1 is what changed.

To get wider coverage, put the scope in the prompt itself:

```text
Apply this formatting to every section, not just the first one
```

The same habit works for any repeated structure: say that the rule covers all items.